# Planning memo: extending a flagged-message reader to a second platform

**Situation.** We have a tool that reads flagged messages on Claude Platform through the Safety Cases API, the part of the Compliance API that serves the Safety Cases Anthropic sends us to investigate. We want the same tool to work for Claude Platform on AWS and for Claude Models on Google Cloud (Anthropic managed).

**Availability.** All three targets are covered. Messages API support is in beta for all models on the Claude API, on AWS and on Google Cloud, and the Safety Cases API itself is beta on every model.

**What carries over.** Our read queue is built from the messages that a Safety Case lists. On Claude Platform, an access token with the `flagged_messages:read` scope can read a message only when one of our Safety Cases lists it. AWS and Google Cloud apply that listing requirement to every read, so the queue logic stays as it is.

**What differs: messages sent with a user profile.**

| Platform | Readable through the API? |
| --- | --- |
| Claude Platform, access token | No |
| Claude Platform, Enterprise Admin API key | With some keys, in some organizations |
| AWS or Google Cloud | No |

On AWS and Google Cloud, the fallback is the message's Transcript file in the workspace's Case bucket. That fallback exists only if the workspace has a Case bucket, so the tool has to check first.

**Required change.** The code path that sets `anthropic-user-profile-id` must never run for AWS or Google Cloud. On those two platforms a read that includes the header fails, so the request builder will strip it from every message read.

**Open item.** Before we rely on an Enterprise Admin API key on Claude Platform, we need to confirm that our key and our organization are among those that can read user-profile messages.